**Ask whether the install is new before adding the line**

A team lead is writing onboarding notes for an agent that drafts restaurant shift rosters. New hires install the tool from scratch, while veterans move an existing setup to a newer release. Both groups might see `docker compose up` stop with this message on self-hosted Claude Managed Agents:

```text
required variable CMA_PG_USER is missing a value
```

The notes need two branches for the Docker Compose development stack. Someone doing a new install adds this line to the `.env` settings file:

```text
CMA_PG_USER=cma_server
```

They then start the stack again:

```bash
docker compose up --build -d
```

Someone upgrading a stack must leave that line out. For them, the notes point to the dedicated upgrade fix for a missing `CMA_PG_USER`, which replaces the new-install steps entirely.